**Q: I saw that the Marketing plugin's competitive-brief skill looks at a rival's job ads. My guess is that's to read where the company is heading. Is that the idea?**

That's right. According to the competitive-brief skill in Anthropic's knowledge-work-plugins repository, job postings are hiring signals that reveal a competitor's strategic priorities and indicate its strategic direction. The example the skill gives is a company hiring for a new product line or market. Postings are classed as a primary source, since they come directly from the competitor. They are an optional step in the skill's web research process, and they are also among the things for which it recommends setting up ongoing real-time alerts.